**`auto` vs `always_ask` on Bedrock Managed Agents. Isn't `auto` just auto-approve?**

It isn't. `auto` is a permission policy with three possible results for a tool call in Claude Managed Agents on Amazon Bedrock (beta): the call runs without your approval, it waits for your approval, or it is denied. Your client therefore has to be ready for a pause even when many calls go straight through.

`always_ask` has one behavior: each call waits until you approve it. It is written like this:

```json
{"type": "always_ask"}
```

When no policy is set in `default_config`, the agent toolset (built-in tools) and MCP toolsets get `auto`, or `always_ask` where `auto` isn't available. The memory toolset has a different default, `always_allow`, under which memories are written and deleted without approval.